**First time touching the Zoom Phone API here. I want to manage blocked lists end to end: make them, look at them, change them, get rid of them. What scope names should I be looking for?**

The Zoom plugin in `anthropics/knowledge-work-plugins` lists five blocked list endpoints in its granular OAuth scopes reference. Creating a blocked list uses `phone:write:blocked_list`. Getting one list's details uses `phone:read:blocked_list`, and listing them uses `phone:read:list_blocked_lists`. Updating uses `phone:update:blocked_list`, and deleting uses `phone:delete:blocked_list`.

Every one takes `:admin` or `:master` at the end. The `:admin` set reads:

```
phone:write:blocked_list:admin
phone:read:blocked_list:admin
phone:read:list_blocked_lists:admin
phone:update:blocked_list:admin
phone:delete:blocked_list:admin
```